**Q: Once our policy is written as a skill, Claude Code has to follow it, so we can drop the other checks. Correct?**

Not correct. A skill is a control, but an advisory one. It makes Claude likely to apply the policy while the code is being written, and nothing forces a given session to comply. When a policy must always hold, put something deterministic behind the skill. One option is a hook, a command Claude Code runs on each matching action, that blocks the action. Another is a review pass that re-checks the policy at the pull request. Keep the skill so that violations are rare, and keep the deterministic layer for rules that allow no exceptions.